# Which claude-tag-oncall prompt fits the situation?

According to the README of the claude-tag-oncall plugin, Slack offers no slash commands here. A person asks @Claude in the channel in plain language, and the matching skill runs. This guide pairs needs with skills and wording. An incident channel is opened for one incident, while a monitoring channel is a team's standing channel for alerts.

**Something looks broken, or an alert needs checking.** Use `incident-investigate`. Ask anywhere in an incident channel; in the monitoring channel, reply in the alert's thread. One sentence is the usual length, such as "@Claude is this alert real?" or "@Claude investigate why the site is down", and the skill expands it without needing a detailed brief. A pasted alert, monitor or dashboard link with a question about what's going on also works.

**The question is about the alert feed as a whole.** This is still `incident-investigate`: "@Claude which of these alerts matter?", "@Claude did we miss anything overnight?" or "@Claude is this channel too noisy?".

**A customer has a problem.** The same skill takes it: "@Claude support escalated this ticket <link> — what went wrong?".

**The incident is live and people need its status.** In the incident channel, `incident-sitrep` produces a situation report from "@Claude sitrep", "@Claude where are we?" or "@Claude catch me up". It also responds to "@Claude write a customer-facing update".

**The incident has been mitigated.** Ask for `incident-postmortem` in the incident channel with "@Claude write the postmortem" or "@Claude write up this incident".

**The rotation is changing.** `oncall-handoff` usually runs on a schedule at that point, and "@Claude run the handoff" starts it manually.